# Design note: letting `stop_reason` gate tool execution in the streaming Python tool runner

**Context.** An application streams Claude API turns through the `anthropic` Python SDK's tool runner (`client.beta.messages.tool_runner(...)`, beta namespace, `stream=True`) and mirrors the conversation into its own list so that it can restart after a failure.

**Constraint.** `runner.generate_tool_call_response()` does more than fetch a value: calling it runs the tools. The turn's `stop_reason` must therefore be known before the call is made.

**Decision.** Each yielded stream is handled in a fixed sequence. The application reads `stream.get_final_message()`, appends the message as the assistant turn, and then branches:

| `stop_reason` | Call `generate_tool_call_response()`? | Added after the assistant turn |
|---|---|---|
| `tool_use` | Yes | The returned `tool_result` user turn, when not `None` |
| `pause_turn` | Yes | Nothing, because the result is `None` |
| Anything else | Never for that turn | Nothing; the loop stops |

**Paused turns.** A paused turn continues the conversation but has no tool-call response. Appending the return value unconditionally would put `None` into the history, so the append is guarded by an `is not None` test. Resumption depends on the package version. Starting with `anthropic` 1.1.0 the runner resumes `pause_turn` itself, and releases before that leave it unresumed.

**Truncated answers.** When a text answer is cut off, the runner treats it as the final message. It lands in the last row of the table: the assistant turn has been recorded, no tools are executed, and the loop ends with that message.